**Connecting an organization's users without a consent screen**

An organization may want its users connected to a remote MCP server in Claude without each of them going through an interactive consent step. This is called auto-connect, and it works through an identity assertion signed either by the organization's identity provider or by Claude. A developer who wants their server to accept those assertions and offer auto-connect does so by supporting Enterprise Managed Auth.